Which linked organizations hear about an unsuccessful login depends on the email address involved. The Compliance API Activity Feed looks to the member with that address and gives a copy of the failure to that member's organizations, setting each copy's `organization_id` to the receiving organization. The parent organization keeps the original entry. Two activity types follow this rule: `sso_login_failed` for SSO attempts and `magic_link_login_failed` for attempts by email link. The feed does not backfill such copies, so they start in December 2026.